For two years a travel-tech company has sold an itinerary-writing app to tour operators. This spring it began reselling raw Claude API access to a few agencies that build their own tools. The developer registering all of these customers with Anthropic needs a way to mark the difference.

A user profile, the record created by `POST /v1/user_profiles` for attributing an end customer's requests, has an `access_type` for this. A customer that buys API access from the company gets `"passthrough"`. For a customer that uses the company's product, the field is left out and defaults to `application`. In the Python SDK:

```python
agency = client.user_profiles.create(
    name="Example Agency",
    access_type="passthrough",
)
operator = client.user_profiles.create(
    name="Example Tours",
)
```

The call isn't idempotent, so each returned `uprof_` ID is stored on the matching customer record.